An IT administrator at a manufacturing company has already set up custom roles in Claude for engineering, procurement and plant management. The company is interested in the beta that merges chat and Cowork, and he wants to know whether access can follow those roles.

It can, provided the company is on an Enterprise plan. The beta is unified Claude, announced by Anthropic on October 8, 2026 and off by default. On Enterprise plans, access to it can be set for custom roles in Organization settings > Roles.

This is in addition to the organization-wide switch, which is in a different place. An Owner or Primary Owner turns on "Chat and Cowork unified (beta)" for the whole organization in Organization settings > Capabilities. Both Team and Enterprise organizations can opt in to the beta, while Anthropic describes the custom-role option for Enterprise plans.